A grading rubric written as free-form markdown can travel with a hillclimb eval report on Claude Platform: it goes into `state.json` as one optional top-level string, `metrics_md`. Runtime measurements such as latency or token counts are configured separately. The report shows a default set of them unless the state names its own, and the optional array for doing so is `perf_fields`, of type `PerfField[]`.